**Q: Before I wire up our tooling to the Compliance API on the Claude Platform, I want to check something. My understanding is that once we send our answer on a review case, that's final and we can't open it back up. Is that correct?**

That's correct. The Respond to Review Case endpoint in the beta Compliance API sends your conclusion on a review case, and the response closes that case. A closed case can't be reopened, so send the request only when your conclusion is ready.

```
POST /v1/compliance/review/cases/{case_id}/respond
```

Closed cases still appear in listings: `GET /v1/compliance/review/cases` returns both open and closed cases unless `status` is set.